Nadia runs a small microbiology lab and uses Claude the way most of her colleagues do: she types a question when she is stuck and closes the window. She suspects there is a more deliberate way to work with it, but she has one free afternoon and wants to know what she is signing up for. Claude Academy offers a course for this, AI Fluency for Scientists, currently in beta. It is a structured program that teaches how to approach scientific work in an AI-fluent way. The course has 40 lessons and takes about 3 hours in total, which fits the afternoon Nadia has set aside. If she hoped to add a credential to her profile, she should know beforehand that the course gives no completion badge.